**Claude Cowork: sub-agents**

Claude Cowork may spin up multiple sub-agents when the work is complex. Sub-agents are additional agents started for the task, and in Claude Cowork they run in parallel. Anthropic's Claude Cowork product guide mentions them in its account of what to expect during a task, and its wording is "may": they are a possibility for complex work, not something promised for every task.